`client.messages().parse::<Order>(params)` takes the place of `create()` when a Rust program wants structured outputs, meaning JSON in a shape that the program defines. In the Anthropic Rust SDK (beta), with the `schemars` Cargo feature enabled, the call makes Claude reply with JSON that matches `Order` and deserializes it into `parsed_output`.

```rust
#[derive(serde::Deserialize, schemars::JsonSchema)]
struct Order {
    product: String,
    /// Unit price in dollars
    price: f64,
}

let reply = client.messages().parse::<Order>(params).await?;
let Order { product, price } = reply.parsed_output?;
```